**Only one activity type. Still need the empty brackets?**

*I'm filtering Claude Compliance API activities and sent `activity_types` as the parameter name, since the `[]` looked like notation rather than part of the name. Got a 400.*

The suffix belongs to the name. Array filters are defined with `[]`, so the parameter is `activity_types[]`, and the bare `activity_types` is something the endpoint does not recognize. The Compliance API rejects unrecognized query parameters rather than ignoring them. Your response is a 400 `invalid_request_error` whose message names the parameter you sent and, because a missing `[]` is a near miss, suggests the defined name. Add the suffix and resend. The endpoint's page in the Compliance API reference shows the exact parameter names it accepts.